**Q: Everyone else on my project uses a Mac, and their instructions for Anthropic's `ant` CLI start with Homebrew. I'm the lone Windows person. What's my version of the setup, and is there a catch?**

Use Windows Subsystem for Linux (WSL). Open a WSL shell and run the curl installer there:

```bash
curl -fsSL https://platform.claude.com/install/ant.sh | sh
```

The catch concerns where your code runs. Should you sign in from inside WSL with `ant auth login`, your Claude API code needs to run inside WSL as well so that it finds that sign-in. In practice, launch your scripts from the WSL side rather than from regular Windows. Your teammates' `brew install anthropics/tap/ant` command is the macOS route, so swap it for the curl line.